**Summary indexing (Level 2 of the Claude Cookbook RAG guide)**

Summary indexing is the Level 2 technique in the Claude Cookbook guide to retrieval augmented generation (RAG), published July 2, 2024. It changes what gets embedded. Rather than embedding document chunks directly, the pipeline first has Claude (`claude-haiku-5-5` in the guide's Python code) write a concise summary of each chunk. That summary is then embedded together with the chunk's original content.